**`environment_variable` credential type in Managed Agents: at what point is the secret actually applied?**

It is applied at egress. In Claude Managed Agents, a vault is a store of credentials that Anthropic manages on your behalf, and an `environment_variable` credential kept there is substituted into outbound requests as they leave. This type sits alongside the vault's other category, MCP credentials, which are either OAuth with auto-refresh or static bearer tokens. To use one, create it as a credential inside a vault with `POST /v1/vaults/{vault_id}/credentials`, then attach that vault to the session through `vault_ids`. These are beta endpoints that require `anthropic-beta: managed-agents-2026-04-01`.